Spotting the costliest or most recently created agent session in a workspace starts with a list of all of them. For Claude Managed Agents (beta), one list shows each session's cost and creation time along with its status, agent, token usage, and creator. Find it on the Claude Console's Sessions page (`platform.claude.com/sessions`). From there, Developers and Admins, and no one else, can open the session viewer by selecting a session.